At a climbing gym, the membership chatbot swallows every error from its resends after a Claude refusal, so staff never learn when all of them failed. The developer wants early rejections ignored and the final one reported.

The Python step-down loop for fallback credit (beta on Claude Platform, `fallback-credit-2026-07-01`) behaves that way. Here `attempts` holds pairs of messages and a credit token (or `None`), ordered from continuation to plain resend:

```python
def send(model, messages, token=None):
    return client.beta.messages.create(
        model=model,
        max_tokens=1024,
        cache_control={"type": "ephemeral"},
        messages=messages,
        fallback_credit_token=token or anthropic.omit,
        betas=["fallback-credit-2026-07-01"],
    )


for index, (retry_messages, retry_token) in enumerate(attempts, start=1):
    try:
        response = send("claude-opus-4-8", retry_messages, retry_token)
        break
    except anthropic.BadRequestError:
        if index == len(attempts):
            raise
```

Success breaks out of the loop. A 400 error on an earlier attempt passes silently to the next one, while a 400 on the last attempt is raised to the caller.